**I'm on the Pro plan and already have Claude Code desktop installed. I should be able to get the redesigned version just by updating, shouldn't I?**

Yes. When Anthropic released the redesigned Claude Code desktop app on April 14, 2026, it made the app available to all Claude Code users on the Pro, Max, Team and Enterprise plans, and also via the Claude API. Since you already have the app, you get the new version by updating it and then restarting. Anyone who doesn't have it yet can download the app.